**Listing everywhere a self-hosted Managed Agents server stores data**

An inventory that stops at the database can miss two places. With the Files API on, the self-hosted Claude Managed Agents database knows a file's name, size, and owner, while the contents sit in a bucket or directory called your file store. Vault credential secrets can be split by age: those stored before the change remain in the database, and those for new credentials go elsewhere once you configure a secret manager.